**Q: I'm in the middle of a Claude Code cloud session and want Claude to consult another team's private repo. My GitHub account can view it but can't push. Is it worth trying to add?**

Yes. Claude Code 2.1.283, dated September 25, 2026, improved adding a repository to a running cloud session for exactly this case: a private repository that your GitHub account can read but not push to attached for reading. Two limits follow from that. Your GitHub account needs read access to the private repository, and the repository attaches for reading, so treat it as material for Claude to consult during the session.